To get from a suggested place to turn-by-turn directions, an Android user chatting with Claude selects the place, which opens it in Google Maps for navigation. Before choosing, the user can tap any of the suggested places to see more details. Both steps happen on the interactive map that Claude on Android can show when it suggests locations. Team and Enterprise members should note that they currently can't use the tool that lets Claude access their own location.